**Q: I'm new to the Claude platform's admin side. Which API calls manage where a Claude Tag Bundle is attached in Slack?**

Those are the Bundle Targets endpoints in the Claude platform's beta organization API. A Bundle Target is the record of a Bundle's attachment to a Slack channel or Slack workspace. All four operations sit under `/v1/organizations/claude_tag/bundles/{bundle_id}/targets`:

```
GET    /v1/organizations/claude_tag/bundles/{bundle_id}/targets
POST   /v1/organizations/claude_tag/bundles/{bundle_id}/targets
GET    /v1/organizations/claude_tag/bundles/{bundle_id}/targets/{target_id}
DELETE /v1/organizations/claude_tag/bundles/{bundle_id}/targets/{target_id}
```

In that order, they are List Bundle Targets, Attach Bundle, Get Bundle Target and Detach Bundle. Listing and attaching need only the `bundle_id` in the path, while getting and detaching also take the `target_id` of one Bundle Target.